User and developer are the Claude Platform organization roles whose holders must be added manually to each workspace, a workspace being a separate area for a project, environment or team within the organization. Four workspace roles can be assigned to these members: Workspace Admin, Workspace Developer, Workspace Limited Developer and Workspace User. Workspace Billing is not among the choices, because it is inherited from the organization `billing` role.